**Questions and answers: what Legora took from coding agents**

*Which parts of Legora's legal-AI agent were rebuilt on ideas from coding agents?*

Three are named in the description of the Code with Claude session "What legal agents inherit from coding agents: lessons from Legora." They are bulk review, linting and document editing. The description says that Legora rebuilt each of them around coding-agent principles.

*Did everything in the agent come directly from coding agents?*

No. Direct reuse was only one of three patterns that shaped the agent. Some things Legora could reuse from coding agents, other things it had to translate, and the rest it had to invent. Reuse, translation and invention together form the framework of the talk.

*Who gave the talk?*

Jakob Emmerling presented it. He is identified as a Staff Software Engineer at Legora, so the account of the three patterns and of the rebuilt features comes from an engineer at the company that built the agent.

*Was the agent shown, or only described?*

It was shown. Emmerling's Code with Claude session paired his explanation of how document editing, linting and bulk review were rebuilt with a live demonstration of the legal-AI agent.